The Attribute Mappings page in PingOne Admin, at Connections → Applications → [Claude app] → Attribute Mappings, is where to begin confirming an SSO/SCIM email mismatch for a Claude Enterprise or Console organization. Find the attribute mapped to `emails[primary].value` or `email` and note which PingOne user attribute feeds it; that is the SCIM provisioning source. Then open the same app's SAML or OIDC tab and note the source of the attribute or claim mapped to email. If the two sources are different PingOne attributes, the mismatch is confirmed.